Halfway through a long contract-drafting session, a lawyer asks the drafting tool to switch to British spelling. The app handles this by editing the very first message in the stored history and resending everything to Claude Sonnet 5.5 through the Claude API. The next call comes back with a 400 error.

Claude Sonnet 5.5 is a model with preserved thinking, where Claude keeps its earlier thinking across turns. Changing the system prompt, the tools, or an earlier message can make the thinking after that point invalid. The request then fails the prefix check and can get a 400 error.

The fix is to append. Everything already sent stays as it was, the spelling request goes at the end of the conversation, and later requests keep it in that position. Updates to tools and other context follow the same pattern.